**Q: I have the ID of one spend limit increase request from my organization. How do I look up just that one in the Claude API?**

Use the Get Spend Limit Increase Request endpoint, which belongs to the beta organization part of the Claude API. It is a `GET` call with the request's ID as the last segment of the path:

```
GET /v1/organizations/spend_limit_increase_requests/{spend_limit_increase_request_id}
```

Put your ID where `{spend_limit_increase_request_id}` appears and send the call to `https://api.anthropic.com`. You get back that one request as a `BetaSpendLimitIncreaseRequest` object. If the request is still `pending`, the response also carries a live `spend_summary` for the person who asked for the increase.